**Tracing one person's activity, chats, and sessions**

Pulling a single member's records from the Claude Compliance API involves different parameter names: `actor_ids[]` for the Activity Feed, and `user_ids[]` for chats and messages or for remote sessions. Local sessions cannot be filtered by user, so check `user.id` on each returned session instead. The two filters take the same identifier, such as `user_01WxYzAbCdEfGhJkMnPqRsTu`, which is the `id` supplied by the List organization users endpoint.